**How to spread lessons about AI coding tools: DoorDash's practices**

These steps describe what DoorDash co-founder and CTO Andy Fang said he encourages at DoorDash, as he explained to Boris Cherny, creator of Claude Code, in an Office Hours conversation.

1. **Do not assume you know who has the lessons.** Fang said early adopters and power users of coding agents are hard to predict. A person who is highly productive in an existing setup may resist initially, and an unexpected colleague may take to the tools.

2. **Give each team its own place to talk.** Every team, in Fang's view, needs channels and forums where people feel comfortable sharing.

3. **Ask for shortcomings along with wins.** Fang called it just as important to show a workflow that didn't work, or an integration that wasted a bunch of tokens, as to show something that succeeded.

4. **Get the lessons written down.** DoorDash emphasizes written artifacts, meaning write-ups of how people use AI in their work. An all-hands talk or a team Slack channel is one way to discuss workflows, but Fang can share a written artifact with the entire company, and agents can pick it up and learn from it too.

5. **Use time constraints to expose problems.** Fang said that setting targets such as 3 to 5x faster delivery is eye-opening about the challenges people run into. Many of those concern how people use coding agents and how they use standardized skills so that everyone gets the learnings of the most prolific people.

One limit applies to the fourth step. Fang reported some success with written artifacts but acknowledged that the practice is hard to enforce uniformly in an organization of DoorDash's size.